A furniture workshop's owner returns from a trade fair to a message from the Claude Fable 5 agent that fixed her cutting-list software. It starts mid-thought, packs four file names into one line, and refers to "path C," a label she has never seen.

Her developer adds the suggested readability addendum to the prompt. It has the model write its final message after unwatched work as a re-grounding rather than a continuation of its working thread. The closing paragraph sets the rules:

```text
When you write the summary at the end, drop the working shorthand. Write complete sentences. Spell out terms. Don't use arrow chains, hyphen-stacked compounds, or labels you made up earlier. When you mention files, commits, flags, or other identifiers, give each one its own plain-language clause. Open with the outcome: one sentence on what happened or what you found. Then the supporting detail. If you have to choose between short and clear, choose clear.
```

Under these rules the report opens with the result, explains each file separately, and may run longer for clarity.